The installer has finished, and Dmitri, a bootcamp graduate setting up his first work laptop, cannot tell whether anything happened. He wants proof that the coding assistant is ready before his pairing session starts.

For the Claude Code terminal CLI, the check takes one command. After the installer completes, he opens a new terminal window and runs:

```bash
claude --version
```

A working installation answers with a version number. If the terminal instead reports `command not found` or `not recognized` for `claude`, the thing to verify is his PATH. Other errors call for different fixes: `syntax error near unexpected token '<'` or a `403`, for example, belongs to Claude Code's installation troubleshooting, which matches errors to fixes and lists alternative install methods.